Someone reading an ip-legal practice profile who wants to know where the practice enforces should look under the heading `## Enforcement posture`, while the jurisdictions collected during setup sit under `Registered in:` within `## IP practice profile`. Both entries come from the "Jurisdiction footprint" questions, and they are written by the cold-start-interview skill of the ip-legal plugin in the GitHub repository anthropics/claude-for-legal.